The storefront has stopped loading, and Lucia, a web developer, has no time to write a careful description of the problem. The claude-tag-oncall plugin's `incident-investigate` skill doesn't expect one. Its README says prompts will usually be one short sentence, which the skill expands rather than expecting a detailed brief. Lucia can post "@Claude investigate why the site is down" anywhere in the incident channel, the short-lived Slack channel opened for the outage. In the team's standing monitoring channel, she would instead reply in the alert's thread, for example with "@Claude is this alert real?". Pasting an alert, monitor or dashboard link and asking what's going on works too. The skill triages, investigates and reports findings a human can check.